A managing editor at a home-repair website assigns articles to freelancers each week. She knows her team's search analytics plugin for Claude reports on brand visibility, and she asks whether it has anything for planning and drafting articles too.

The plugin is Conductor, an MCP server listed in the Claude marketplace on claude.com, and its tool list does extend to content work. Three tools are named for content briefs:

```
create_content_brief
get_content_brief_insights
update_content_brief_insights
```

Four are named for drafts:

```
generate_draft_content
get_draft
list_drafts
update_draft_content
```

The list also includes `get_content_score` and `update_comparison_pages`. These nine sit in the same server as tools such as `keyword_insights` and `ai_brand_insights`, so the brief and draft tools come under the one Conductor listing whose stated purpose is to "Analyze your brand presence and sentiment in AI".